**My friends and I have a busy group thread. Am I right that Claude, connected through the Claude Code iMessage plugin, can sit in a group chat without answering every single message?**

That's right. The iMessage plugin for Claude Code on macOS supports group chats, and it handles them with mention patterns. A mention pattern defines what counts as addressing Claude, and the patterns are configurable. With them in place, Claude responds only when it is addressed, so the rest of the group's back-and-forth doesn't draw a reply. The plugin also has built-in access control, managed with `/imessage:access`, for deciding who can reach the assistant.